**My old eval saves grades and transcripts in separate runs. Can hillclimb reuse that folder?**

*We have a results directory from an earlier eval of our Claude app. One script collects scores, and another regenerates transcripts later.*

The folder can stay, but that split can't. `/claude-api hillclimb`, the loop that changes your app and reruns a fixed eval, keeps an existing results directory and file layout as long as each run produces the per-case data it needs: the full transcript, `model`, `usage` and the grade dict, all from the same model call. Transcripts regenerated afterward come from a different call than the one that was graded, so change the runner to capture all four together. The default `.claude/hillclimb/<flow>/` layout is meant for starting fresh.